`anthropic.BetaClearToolUses20250919EditTriggerUnionParam` is the type of the `Trigger` field on `BetaClearToolUses20250919EditParam`, the Anthropic Go SDK's beta edit for clearing old tool results on the Claude API (beta `context-management-2025-06-27`). Being a union, it is filled through a member such as `OfInputTokens`. Its neighbors differ: `Keep` is the plain struct `anthropic.BetaToolUsesKeepParam`, and `ClearAtLeast` is the plain struct `anthropic.BetaInputTokensClearAtLeastParam`.

```go
Trigger:      anthropic.BetaClearToolUses20250919EditTriggerUnionParam{OfInputTokens: &anthropic.BetaInputTokensTriggerParam{Value: 30000}},
Keep:         anthropic.BetaToolUsesKeepParam{Value: 3},
ClearAtLeast: anthropic.BetaInputTokensClearAtLeastParam{Value: 5000},
```